Nobody at a small weather-alert company remembers how their k3s cluster was installed three years ago. Now the service that rewrites forecasts as short text alerts is being connected to the Claude API, and the developer needs the exact URL the cluster uses when it signs tokens for pods. His first instinct is to dig through old install scripts.

The cluster reports the value itself. In Workload Identity Federation (WIF) with self-managed Kubernetes, the cluster's API server is the OIDC issuer, and it publishes a discovery document that names the issuer URL. One command reads it:

```bash
kubectl get --raw /.well-known/openid-configuration | jq -r .issuer
```

The output is what he enters as `issuer_url` when registering the federation issuer in the Claude Console. One exception applies: on a cluster that runs SPIRE, the SPIRE OIDC Discovery Provider is the issuer instead of the API server.